**My recount matched. Now what?**

*Recounted one number in Claude's signal audit tab from our export. It matches. Do I need to redo all the others?*

You don't. A signal audit is the tab of a workbook, built by Claude from your uploaded data, that shows which screening criteria actually predict success. The recommended check is a single spot check: choose one figure, such as the success rate behind your strongest signal, and count it by hand from the raw rows of your export. When that hand count matches Claude's figure, you can rely on the rest of that tab. Do this check before you change a screening step based on the audit, and make sure that the count comes from the export's raw rows.